The Claude Console Billing page (`platform.claude.com/spending/billing`) offers two ways to keep Claude API requests running after the monthly credits included with a Claude Max, Ultra, or Team plan are spent. The first is to purchase credits. The second is to turn on auto-reload, which adds credits to the purchased balance. With purchased credits available, requests continue on them once the included amount is used up; an organization with no credits of either kind sees requests stop until its next monthly credits arrive.